# Worked example: one credential helper, two environments

A platform team runs Claude Desktop on 3P and gets inference tokens from a credential helper, an executable that prints the token to stdout. Most staff use production, and a test group uses staging. The team wants to install only one script.

By default the helper is started with no arguments, so the team adds `inferenceCredentialHelperArgs`, a JSON array of strings. The production configuration is:

```json
{
  "inferenceCredentialHelper": "/opt/corp/bin/corp-cred-helper",
  "inferenceCredentialHelperArgs": ["--environment", "production"]
}
```

Claude Desktop passes each entry as one argument, in order and exactly as written, and so it runs `/opt/corp/bin/corp-cred-helper --environment production`. The test group's configuration changes only the second entry, to `"staging"`.

An engineer suggests a third and fourth entry, `"--secret"` and the broker password. The team declines, because arguments are included in the diagnostic report and are visible to other processes on the device. The script fetches the secret itself.

Another draft uses the entry `"%TENANT%"`. Percent signs are forbidden in an entry, along with double quotes and control characters, and an entry can't be empty. Had it shipped, Claude Desktop would not have run the helper and would have told users that the configuration can't be used until the entry is fixed.

Later the team delivers these settings from a bootstrap server, which may send the arguments and the Windows helper path (`inferenceCredentialHelperWindows`) under the same user-consent rule as the helper path. This fragment shows where the fields go in the nested `bootstrap-config-v2` format:

```json
{
  "inference": {
    "credential": {
      "command": "/opt/corp/bin/corp-cred-helper",
      "commandWindows": "C:\\Program Files\\Corp\\cred-helper.exe",
      "args": ["--environment", "production"]
    }
  }
}
```